**Q: I wrote `if details.fallback_has_prefill_claim:` before continuing a refused Claude response. That's right, isn't it?**

It's too strict. In fallback credit recovery (a Claude Platform beta, header `fallback-credit-2026-07-01`, that bills a retry carrying the refusal's token at cache read prices), you should try continuing the partial response unless that flag is explicitly `false`. Some cloud platforms can leave the flag out, and a truthiness test would skip the continuation whenever it is missing. With the Python SDK, compare against `False` directly:

```python
details = response.stop_details
try_continuation = details.fallback_has_prefill_claim is not False
```

A true or missing flag then leads to a continuation attempt, and only `false` sends you straight to resending the original request with the token.